**Where `inference_geo` goes in an agent definition**

`inference_geo` belongs inside the `model` object of a Claude Managed Agents agent, and it is set when the agent is created. The setting determines where that agent's model inference runs. It can also be overridden for a single session, so one session can use a different geo from the one on the agent. Managed Agents gained this control on August 7, 2026.